`OfBetaManagedAgentsAgent` is the typed variant of `anthropic.BetaSessionNewParamsAgentUnion` in the Anthropic Go SDK. It starts a Claude Managed Agents session on a specific version of an agent and is used in place of `OfString`, which carries only the ID. Go SDK 2.16.0 and earlier name this field `OfBetaManagedAgentsAgents`, with a trailing "s". In the fragment, `version` stands for the wanted agent version.

```go
Agent: anthropic.BetaSessionNewParamsAgentUnion{
    OfBetaManagedAgentsAgent: &anthropic.BetaManagedAgentsAgentParams{
        ID:      agent.ID,
        Version: anthropic.Int(version),
    },
},
```